# Anatomy of a triage reference in Anthropic's oncall-kit

Anthropic's GitHub repository anthropics/oncall-kit is a reference implementation, not maintained, for putting Claude in a team's incident channel. Among its files is `skills/triage/references/runner-infra.md`, a triage reference for failures in runner infrastructure, meaning the machines that execute continuous integration (CI) jobs. The file is a worked example. Everything in it is fictional and belongs to the kit's invented "webshop-CI" universe. A team's real version is drafted by the Mine phase of `oncall-setup` from that team's own incident history, and a team whose on-call does not cover this failure class is told to delete the file.

What carries over from the example to a real reference is its shape, which has five parts in this order: Symptoms, First checks, Correlation table, Known causes and Escalation. The correlation table has one extra requirement, that every row carries provenance. In the example, provenance is a count of how often the pattern was seen plus the incident IDs, such as *(seen 2×: INC-108, INC-122)*. A row can also be flagged as unconfirmed, as in *(seen 1×, unverified: INC-125)*. These incident numbers are part of the fiction.

The Symptoms part defines what belongs to the failure class. The runner-infra example names four:

- Jobs are queued but do not start, and queue age climbs.
- Jobs start and then die mid-run, from out-of-memory (OOM), disk or network trouble.
- One runner class is unhealthy while the others are fine.
- The cloud provider returns capacity errors because an instance type is unavailable.